**Q: A teammate says auto-allow in Claude Code is risk-free because everything stays inside the sandbox anyway. True?**

No. Auto-allow is the Bash sandboxing mode in which Claude Code approves most sandboxed commands for you, and it carries two risks. The first is that Bash commands can change or delete files with no prompt in any folder that sandboxed commands can write to. The second is that what a command writes doesn't necessarily stay in the sandbox. A script written to one of those folders can later run outside it. For example, Claude can ask to rerun the script unsandboxed, or you might run it yourself. If you want to keep reviewing commands, use the regular permissions sandbox mode, which applies the same limits.